**Q: Three independent approaches died on the same obstruction. As I understand the math-olympiad verifier patterns, it could still be an artifact of my reduction and absent from the real problem. Correct?**

Correct. Pattern 19, "Derived obstruction vs base obstruction", in verifier_patterns.md from the math-olympiad plugin in Anthropic's claude-plugins-official repository, applies when one obstruction kills 3 or more independent approaches. Name the object the obstruction is about, ask whether you started with it or a reduction produced it, and compute the disputed property on the original object, before any reduction.

In the pattern's example, "det(Hessian) = 0, ruled surface, decoupling fails" holds for the phase log(2πm−θ). The base phase is nθ − t·log(n), and its Hessian has det = −1. The obstruction lived in the proxy.